**Q: I've heard a few dozen human-labelled examples is usually enough to sanity-check an LLM judge. True? And what agreement rate should I be aiming for?**

True, per the audit checklist in Anthropic's eval-audit-and-sweep skill (`references/audit.md` in the cwc-workshops repository). It says the judge should be validated on a sample that humans labelled independently, and that a few dozen examples is usually enough. The figure to look at is how often the judge and the humans agree on clear-cut cases. If that agreement is well below about 90%, the checklist says the judge prompt usually needs another iteration before its scores can be trusted for comparing models.